An embedding's size depends on how many values it contains and on how precisely each value is stored, and Voyage AI exposes a separate control for each. To receive fewer dimensions, on a model that supports multiple output dimensions, pass `output_dimension` (for example `output_dimension=256`). To lower per-value precision, a technique called quantization that is limited to supported models, specify the output data type through `output_dtype`.